**Q: Ran the morning report twice for the same day in Claude for Manufacturing. Two reports now?**

Only one. A run of the `daily-production-report` skill is idempotent, meaning that repeating it does not add a second result: a re-run for the same production day rewrites that day's report instead of creating another. This matters because of Chain 3, the plugin's overnight run, which emits the report so that it already exists before the morning meeting starts. The overnight trigger belongs to the host rather than to the plugin, and the skill tells Claude never to say to a user that the report has been scheduled.